Sachin Malhotra's September 14, 2026 article on scaling test impact analysis at Anthropic offers engineering teams a planning figure: "assume your architecture will be at a 25x load within two quarters." The advice applies whether a team builds its own system or buys one. Test impact analysis is the practice of selecting which tests run on each change, and Anthropic's own CI job volume had increased 25x over six months.